**Is there a way to get much longer outputs from batch requests?**

*We generate very long reports overnight with Claude's Message Batches API from a Java service, and we keep running into the `max_tokens` ceiling. Any option to lift it?*

The `output-300k-2026-03-24` beta raises the `max_tokens` cap to 300,000 for Message Batches on supported models. Claude Opus 5.6 and Claude Sonnet 5.6 are not among them. In the Claude Java SDK, add it on the beta `BatchCreateParams` builder and create the batch through the beta client path:

```java
import com.anthropic.models.beta.messages.batches.BatchCreateParams;

var batch = client.beta().messages().batches().create(BatchCreateParams.builder()
    .addBeta("output-300k-2026-03-24")
    .addRequest(BatchCreateParams.Request.builder()
        .customId("report-1")
        .params(BatchCreateParams.Request.Params.builder()
            .model(supportedModel)
            .maxTokens(300000L)
            .addUserMessage("Write the full report")
            .build())
        .build())
    .build());
```

Set `supportedModel` to the ID of a model that supports this beta.